**An edit that costs more than a cache hit**

Rewording a tool description midway through a Claude conversation might look harmless to someone who expects only a missed cache, which is the outcome of a change under prompt caching. If the conversation runs on a model with preserved thinking, such as Claude Sonnet 5.6, and the request returns thinking blocks, the edit does more: the thinking that follows the changed content is no longer valid. The mechanism responsible works much like prompt caching apart from that heavier result, and it is named the prefix check.